A `command not found` error for `curl` or `gpg` can show up on a newly installed Ubuntu or Debian system, and running `sudo apt install curl gnupg` adds the two tools at once. They are needed to fetch and check the signing key while setting up Anthropic's apt repository. Installing the beta Claude desktop app for Linux through that repository means new versions come in alongside ordinary package updates.